An engineer's internal search keeps surfacing the wrong department's report. Someone asks what one team did about an incident, and the top hit is another team's write-up that mentions the same incident number. Her search is hybrid, meaning it merges results from a vector index and a BM25 keyword index.

The Claude Academy course on Claude with Google Cloud's Vertex AI shows this exact failure. For the query "what did the eng team do with INC-2023-Q4-011?", hybrid search alone put the Cybersecurity section first, even though the Software Engineering section specifically mentions both the engineering team and the incident. The remedy is re-ranking with Claude: she sends the merged results and the user's question to Claude in a prompt, and Claude returns the most relevant documents in order of decreasing relevance. This targets the cases where hybrid search ranks a less fitting chunk first.